Claude Haiku 4.5 has a history threshold that matters on self-hosted Claude Managed Agents 0.16.x or earlier. There, a Claude Haiku 4.5 session holding more than 200,000 tokens of history ends permanently when its next turn comes. An operator rolling back from 0.20.0 to one of those releases should complete any task still needed from such long sessions beforehand, while 0.20.0 is running.